**Q: My SSH host was unreachable all weekend. The message I'd queued in a Code session is sitting above the message box unsent. Also, how long do reconnects wait on a slow jump host?**

Both behaviors date from Claude Desktop v4.23118.0 (2026-11-05). That release changed SSH sessions in Code to hold a message that has waited over a day for its host. The message stays above the message box until you press Send now.

The same release improved reconnecting through a slow proxy command or jump host on Mac and Linux. Your message or Retry waits up to 90 seconds, unless your SSH config sets `ConnectTimeout`.